**My Zoom Video SDK web app needs a message panel, a "now recording" badge and live subtitles. Which events feed each of those?**

Each has its own event in the Zoom Video SDK for Web. `chat-on-message` fires when a chat message is received, `recording-change` fires when the recording state changes, and `caption-message` fires when transcription text is received. The partner-built Zoom plugin's event-handling guide files them under Chat, Recording and Transcription. It notes that recording states include `'Recording'`, `'Paused'` and `'Stopped'`, and that in a caption payload `done=false` marks a partial result while `done=true` marks a final one.

```javascript
client.on('chat-on-message', (payload) => {
  console.log(`[${payload.sender.name}]: ${payload.message}`);
});

client.on('recording-change', (payload) => {
  console.log('Recording:', payload.state);
});
```